A museum's audio-guide scripts are produced by a Go program, and the curators want a consistently sober tone. The developer's workaround is to glue the same tone instruction onto the front of every user message.

A system prompt is the better place for a standing instruction like that. In the Anthropic Go SDK it has its own field, `System`, on `anthropic.MessageNewParams`, separate from `Messages`. The field expects a slice of `anthropic.TextBlockParam` values, so even a single instruction is written as a one-element slice.

```go
messages := []anthropic.MessageParam{
	anthropic.NewUserMessage(anthropic.NewTextBlock("Describe this bronze helmet.")),
}

message, err := client.Messages.New(context.TODO(), anthropic.MessageNewParams{
	Model:     anthropic.ModelClaudeOpus5_6,
	MaxTokens: 1024,
	System: []anthropic.TextBlockParam{
		{Text: "Be very serious at all times."},
	},
	Messages: messages,
})
```

The user message now holds only the exhibit request, and the string-concatenation code can be deleted.